**Designing a human approval queue for Claude Managed Agents. Which event should create the ticket: the tool call or the idle event?**

Create it from the tool call. In Claude Managed Agents (beta), a call arrives as `agent.tool_use`, `agent.mcp_tool_use`, or `agent.custom_tool_use`, and an `evaluated_permission` value of `ask` means that it needs your confirmation. Answer it with a `user.tool_confirmation` event when it arrives.

Triggering on `session.status_idle` is unreliable in two situations: when the agent has workflow runs open, and when the session has async tools. In either one, a call can be waiting for confirmation while the session remains `running`, so a queue fed by idle events wouldn't show it. With async tools, the idle event can come much later or never.